**Pruning an unneeded tool costs earlier thinking**

Once a task's search phase is over, an agent on Claude Fable 5.1 might delete its search tool from the next request. That deletion invalidates the `thinking` blocks produced while the tool was listed, and adding a plain tool midway has the same effect. The Claude API's prefix check, which confirms that everything before a block is unchanged, includes the tool definitions in its comparison. It reports such an addition or removal with the pattern `tool_set_changed`.